Three situations call for a Claude Managed Agents (beta) agent that cannot start workflow runs: the user has ruled workflows out, the user wants the agent kept cheap, or the agent is a simple one. On the `multiagent_20261001` type, doing nothing at creation gives the wrong result, because dynamic workflows start out enabled. The configuration that fits all three situations, and that survives later updates which leave the field out, is this one:

```
workflows: {"type": "disabled"}
```